The advisor tool on Claude Platform involves two model roles: the executor, which is the model using the tool, and its advisor. When Claude Fable 5.2 is the executor, just two model IDs are accepted as advisor: `claude-fable-5-2` and `claude-mythos-5-2`. Claude Mythos 5.2 is available only to verified organizations, so everyone else is left with `claude-fable-5-2`. The restriction is a breaking change from Claude Fable 5.1.